The interpreter is the isolation boundary for a dynamic workflow script (beta) in self-hosted Claude Managed Agents. It blocks the agent-written script from files, the network, other programs, environment variables, credentials and other sessions. No sandbox surrounds the interpreter, and the script executes inside the server's process, where it is the only agent-written code. Leave dynamic workflows on only if your organization accepts agent-written code running outside a sandbox.